**WP Repo Standard only has new, adopt and submit, right?**

Not quite. The summary of WP Repo Standard in the Claude marketplace highlights those three slash commands, but the list of what's included has four components: adopt, assets, new and submit. The extra one, assets, makes or refreshes a WordPress plugin's directory images (the icon, the banner and the screenshots) in `.wordpress-org/`. Of the others, adopt brings an existing plugin or theme repo up to the wordpress-plugin-boilerplate standard, new starts a plugin from that boilerplate, and submit prepares a plugin or theme for the WordPress.org directory and sees it through review.